One helper function is supposed to tag all Claude traffic at a construction-estimating company with the contractor behind it. The helper drops the customer's tag into the request body, whichever route the call takes, and the developer assumes that's enough.

The tag is a user profile ID, the `uprof_` value that lets Anthropic attribute a request to one end customer. Where it goes depends on the surface:

- On the Claude API, it goes in the `anthropic-user-profile-id` header.
- On `/v1/chat/completions`, the OpenAI SDK compatibility endpoint, the API ignores `user_profile_id` in the body. The header is needed there too.
- On Amazon Bedrock, the ID goes in the request body instead of the header.
- Claude Managed Agents sessions ignore user profile IDs.

The helper has to branch by route. A successful response won't reveal a wrong placement, because the response doesn't repeat the ID.